An identity provider registration that a Claude Platform organization no longer uses for Workload Identity Federation can be taken out of service by its `fdis_...` ID. Unneeded service accounts are handled the same way by their `svac_...` ID, through `client.organization.service_accounts.archive("svac_...")`. In both cases, Python code with an `org:admin` token gets the resource back and can read its `archived_at` field. For issuers, the call is `client.organization.federation.issuers.archive`.

```python
client = anthropic.Anthropic()

issuer = client.organization.federation.issuers.archive(
    "fdis_01ABCDEFabcdef0123456789XY"
)

print(f"archived_at: {issuer.archived_at}")
```